A team that wants Claude Code to run through Microsoft Foundry is choosing an Anthropic-operated provider option. That differs from Google Cloud (Google managed), for example, which Google operates. Each cloud provider in Claude Code has a variable that selects it, and for Microsoft Foundry the one to set is `CLAUDE_CODE_USE_FOUNDRY`.